Marco hands three colleagues a stack of Claude's replies to cooking questions, along with one ideal reply for each. The scores come back inconsistent because each reviewer decides differently how close is close enough. The Claude Cookbook recipe "Building evals" (March 3, 2024) offers another way to fill in the golden answer, the reference that a grader compares the output with. For its human-graded eval of open-ended questions, it says the best golden answer to give a human is a set of instructions on what to look for in the model's output.

The recipe's own entries begin with phrases such as "A correct answer should include" or "A correct answer states". One reads: "A correct answer states that the Kansas City Chiefs defeated the San Francisco 49ers." Marco can rewrite each reference the same way, naming what a correct reply has to contain.